Service account keys suit shared or unattended workloads on Claude Platform because they keep working when one person leaves and stop when the service account is archived. When one is chosen to replace a legacy workspace key, the developer doing the migration asks an organization admin to create it. The key should be scoped to the old key's workspace unless the integration needs more than one workspace.